**Q: What can go inside the `match` block of an `anthropic_federation_rule`, and do I have to fill in all of it?**

No, each attribute is optional on its own. In the Anthropic Terraform provider, which is in public beta, `match` holds the conditions a verified JWT must satisfy for the federation rule to apply. It has four attributes: `audience` (String), `claims` (Map of String), `condition` (String) and `subject_prefix` (String).

The block as a whole has a minimum, though. At least one of `subject_prefix`, `claims` or `condition` is required, and a wildcard-only `subject_prefix` such as `*` doesn't count. Setting `audience` alone is not sufficient. An `iss` entry in `claims` that equals the issuer's own `issuer_url` doesn't satisfy the requirement either.